# Who can fix it? Routing project tags failures to the right person

An on-call engineer who handles failures from the Claude Admin API for project tags (beta) can resolve some alone and needs an organization owner for others. The codes below appear in `error.details.error_code`.

## Change the request yourself

- `invalid_tag_value` (`400`): the value violates a rule for tag values. Send one that follows the rules.
- `tag_value_archived` (`400`): the tag key accepts any value, yet this one is archived on the list that the key keeps. Choose another.
- `tag_value_not_on_list` (`400`), when the value isn't on the list at all: this key accepts only listed values, so add it.

## Change where or how you send it

- `ip_not_in_allowed_range` (`403`): the call originated outside the organization's IP allowlist. Move it to an allowed address.
- `404` on everything: repeat the test by listing tag keys with the same Admin API key and headers. If that also returns `404`, the endpoints are unavailable to the request. Look for a missing beta header, or for a key from a parent organization, which you replace with a key from the organization holding the projects. The remaining possibility is that the organization lacks access to project tags.

## Ask an owner

- `tag_value_not_on_list` (`400`), when the value is archived: an owner restores it.
- `too_many_listed_tag_values` (`400`): the list has hit its limit on active values, and an owner can archive some in claude.ai.

One more code concerns the key and not the value: `tag_key_archived` (`400`) means that the whole tag key is archived.